Amara, the only engineer at a nonprofit, wants to check the donation site for security holes. She has no idea how much of the code to include, and she worries about starting something long just before leaving the office.

The Claude Security plugin for Claude Code asks before it begins. After Amara runs `/claude-security` and picks **Scan codebase**, the plugin reads her repository, then offers the whole repository or a focused area. If she answers "I don't know", it picks a sensible default for the repository's size.

Nothing runs until she confirms. That pause matters because a scan may take a while, may use a significant number of tokens, and needs Claude Code left open while it completes. If Amara has to close Claude Code soon, she can hold off and confirm a run the next morning.